A nonprofit program director has just added the Slideworks plugin to Claude and needs slides for a donor meeting. He is unsure which part of the plugin does the work and what kind of request it is meant for.

The relevant part is the skill named `slideworks-deck`. According to its description, it builds consulting-grade PowerPoint slides and decks with the Slideworks connector, the plugin's other component. The connector picks curated layouts on the Slideworks master and renders them. On when it applies, the description says to use the skill whenever the user asks for a deck. His donor presentation is that kind of request, so asking Claude for a deck falls within what `slideworks-deck` is described as handling, with the Slideworks connector choosing and rendering the layouts.